# Worked Example: Giving the Claude Customer Support Agent a Knowledge Base

A developer wants the Claude Customer Support Agent, a quickstart in Anthropic's anthropics/claude-quickstarts repository, to draw on a set of help articles. The app relies on Amazon Bedrock for Retrieval-Augmented Generation (RAG), which means retrieving documents as context for conversations. She already meets the first requirement, an AWS account with Bedrock access. What remains is to create a knowledge base in her chosen AWS region and index the articles in it.

She follows the README's example and uses Amazon S3 storage. S3 requires a bucket to be created first, so she makes one and uploads the articles. Uploading them after the knowledge base exists would also have been possible.

In Amazon Bedrock she clicks "Knowledge base", then "Create knowledge base". She types a name and leaves "Create a new service role" as it is. She picks S3, and for the location she selects her bucket, although a folder or a single document would be accepted too. Her embedding model is Titan Text Embeddings 2, as in the README. She selects "Quick create a new vector store" and confirms.

The knowledge base overview now shows an ID. She opens `ChatArea.tsx` and replaces the placeholders in this array with that ID and a name:

```typescript
const knowledgeBases: KnowledgeBase[] = [
  { id: "your-knowledge-base-id", name: "Your KB Name" },
  // Add more knowledge bases as needed
];
```

The application will use the knowledge base for context retrieval during conversations. A second knowledge base would be another entry in the same array.